A weekly agent job can be checked today instead of next week. Claude Managed Agents (beta) lets a developer fire a scheduled deployment on demand: the session starts at once, and the resulting deployment run record shows `trigger_context.type: "manual"`, whereas cron-triggered runs show `"schedule"`. This on-demand execution goes through the `run` endpoint, called from the Python SDK as follows:

```python
run = client.beta.deployments.run(deployment.id)
```